Kwame's newsletter tool has grown into a tangle: a planning call, a loop of writing calls, and prompt strings scattered between them. He wants one object that holds the prompts and runs the steps in order.

The `FlexibleOrchestrator` class in the Claude Cookbook recipe on the orchestrator-workers pattern (December 19, 2024) has that shape. This Python class takes an `orchestrator_prompt` template for the LLM that plans subtasks, a `worker_prompt` template for the LLMs that perform them, and an optional `model` whose default is `claude-sonnet-5-5`. Its `process(task, context=None)` method holds the coordination logic, calling the orchestrator first and then the workers.

```python
orchestrator = FlexibleOrchestrator(
    orchestrator_prompt=planning_template,
    worker_prompt=writing_template,
)
results = orchestrator.process("Write an intro for our spring issue")
```

Here `planning_template` and `writing_template` are Kwame's own prompt strings.